Professor Okafor has refined his clinic's paper interview forms over many semesters, and he wonders whether his questions will carry over once students start using Claude for Law School Clinics, the legal-clinic plugin in Anthropic's claude-for-legal repository. They can. The plugin's practice-area intake templates, which hold the questions for its `/client-intake` skill, are populated at cold-start, the plugin's initial setup, from the supervising professor's intake form or forms. If he supplies his forms at that point, the templates are filled from them.

A colleague launching a new clinic has no forms yet. When the professor provides none, `/client-intake` falls back on the default question sets found in Step 2 of `client-intake/SKILL.md`. She can read that step to see what her students would be working from.